**Comparing identifier prefixes in `sources` on the Claude Tag Slack workspace resource**

Several kinds of identifier appear in the read-only `sources` schema of `anthropic_beta_claude_tag_slack_workspace`, a resource of the public beta Anthropic Terraform provider. The schema reports which settings level a setting such as `enabled` (whether Claude is on) or `environment_id` (where Claude's sessions run) comes from. The table sets the identifier strings side by side.

| Level | Read-only string | What it identifies | Starts with |
|---|---|---|---|
| `slack_channel` | `slack_channel_id` | the channel | `slch_` |
| `slack_parent_channel` | `slack_channel_id` | the parent channel | `slch_` |
| `slack_workspace` | `slack_workspace_id` | the workspace | `slws_` |
| `slack_grid_channel.slack` | `channel_id` | the channel, by Slack's identifier | `C` or `G` |
| `slack_grid_channel.slack` | `workspace_id` | the workspace the channel is in, by Slack's identifier | `T` |

The first two rows share an attribute name and a prefix, so only the level distinguishes them. Under `sources.enabled`, `sources.environment_id` or `sources.guest_policy`, the `slack_channel_id` inside `slack_channel` refers to the channel. Inside `sources.enabled.slack_parent_channel` or `sources.environment_id.slack_parent_channel`, the same name refers to the parent channel.

A workspace can be identified in two ways. `sources.enabled.slack_workspace` and `sources.environment_id.slack_workspace` give a `slack_workspace_id` that begins with `slws_`. The `workspace_id` nested in `slack_grid_channel.slack` is instead Slack's own identifier, with a value such as `T0123ABCD`. Its companion `channel_id` is also Slack's, and looks like `C0456EFGH`, although it may begin with `G` rather than `C`.